An accounting-software vendor blocked out two days for DNS propagation ahead of releasing its new expense-categorizing add-on. When the engineer submitted it, the Claude Console never asked for a TXT record, and she suspects that she missed a step. The homepage and the sign-in callback even live on two unrelated domains.

Nothing was missed. The add-on is a Linked billing app (Claude Platform OAuth, in beta), which bills Claude API requests to organizations that customers link. Her organization had proven both domains earlier, and a proven domain stays proven and covers its subdomains.

Publishing omits **Prove your domain** when already-proven domains cover the homepage and every redirect URI that isn't local, meaning not on `localhost`, `127.0.0.1`, or `[::1]`. In that situation the redirect URIs may also be off the homepage's domain, so her two-domain layout is allowed. If any of those addresses were uncovered, the skip wouldn't apply.